Zero Data Retention (ZDR) eligibility for the Claude Platform web fetch tool does not govern what websites keep. Publishers might retain request data, such as fetched URLs and request metadata, according to their own policies. The content that was fetched is returned in the API response. The eligibility itself has limits too: restrictions apply to Covered Models, and `web_fetch_20260209` and later versions are not eligible for Legacy ZDR or EFS ZDR by default because they use dynamic filtering.